Claude Code 2.1.90 (April 1, 2026) tightened permissions in three ways. It added `.husky` to the protected directories in acceptEdits mode. It hardened the PowerShell tool's permission checks, fixing a trailing `&` background job bypass, an `-ErrorAction Break` debugger hang, an archive-extraction TOCTOU and parse-fail fallback deny-rule degradation. It also removed `Get-DnsClientCache` and `ipconfig /displaydns` from auto-allow for DNS cache privacy.